To see which brands, products, people, shows or songs young consumers mention most for a given topic, a team can ask Claude for a ranking that includes both the number of mentions and the number of unique respondents. Three filters are available for narrowing it: age, gender and US state. This ranking is one of the capabilities of the Cafeteria connector for Claude, which queries Cafeteria's Gen Next (young consumer) research within the data the team's organization is licensed for.